Sharing training data without disclosing it has been treated as a violation of FTC §5, according to the currency watch in the claude-for-legal product-legal plugin (`references/currency-watch.md`, current as of May 2026). That file, a list of fast-moving areas of product and consumer protection law, ties the point to one case from March 2026: FTC v. Humor Rainbow/OkCupid.